**Recording a social studies standard word for word**

When the `k12-lesson-differentiation` skill (anthropics/k12-teacher-skills repository) tiers a social studies lesson, the standard behind that lesson is recorded exactly as written, without rewording. It can be a state standard or one from C3, the C3 Framework for inquiry design. The skill's mapping for `differentiation.json` places it under two keys and labels the subject with a third:

```
shared.standard_code    the C3 or state standard, verbatim
shared.standard_text    the C3 or state standard, verbatim
shared.subject          "Social Studies"
```